Six Claude models are in use across a logistics firm's internal tools, and the platform engineer is drawing up an upgrade map. She needs to know which older model each prompting guide takes as its starting point.

Most of Anthropic's model-specific prompting guides describe differences from a baseline model:

| Guide for | Compared with |
| --- | --- |
| Claude Fable 5.2 | Earlier models |
| Claude Fable 5.1 | Claude Fable 5 |
| Claude Fable 5 | Claude Opus 4.8 |
| Claude Sonnet 5.5 | Claude Sonnet 5 |
| Claude Sonnet 5 | Claude Sonnet 4.6 |
| Claude Opus 5.6 | Claude Opus 5.5 |
| Claude Opus 5.5 | Claude Opus 5 |
| Claude Opus 5 | Prior Opus models |
| Claude Haiku 5.5 | Claude Haiku 4.5 |

One row crosses model families: the Claude Fable 5 guide is written against Claude Opus 4.8, so it fits a tool that moves between those two.